The `middleware` list passed to an Anthropic SDK client sets the execution order. Middleware is your code that runs around each HTTP request the SDK sends. Entries run in registration order, and each one wraps the entry after it. The first entry's "before" code (everything ahead of the call to the next handler) runs earliest, and its "after" code runs latest. In the Python SDK:

```python
from anthropic import Anthropic

def first(request, call_next):
    print("first: before")   # 1
    response = call_next(request)
    print("first: after")    # 4
    return response

def second(request, call_next):
    print("second: before")  # 2
    response = call_next(request)
    print("second: after")   # 3
    return response

client = Anthropic(middleware=[first, second])
```